Getting the Numbers Back After Hiding Them

Aiko is a line cook who turned on privacy mode in Claude's Personal Finance on her iPhone so that coworkers in the break room would not see her balances. Later, alone on her bus ride home, she wanted to check whether her paycheck had landed and wondered how to bring the figures back.

Privacy mode hides balances in Personal Finance, which is in beta, and on a phone the balances can be shown again by unlocking while the mode stays on. On iPhone, Aiko unlocks with Face ID or her passcode. Her roommate, who uses an Android phone, would unlock with his fingerprint or his passcode instead. In both cases the unlock step reveals the balances again, so Aiko does not need to hunt for the setting just to read her totals.